**Which Claude models and settings belong in a latency sweep**

Look above the model in use as well as below it: any model in Claude's current generation that the account can call is a candidate. For each, list its accepted effort levels and whichever of thinking on, thinking off and up-front thinking off it accepts, then cross them. An older model joins only when the project currently runs it or the user requests it. Everything else remains as in today's setup. The resulting grid holds the configurations of a measured latency search, which compares them on a Claude API project's eval.